**Q: A teammate told me Anthropic says every computer use agent should have batch tools and the advisor tool. Is that the official line?**

It wasn't as of May 13, 2026. Anthropic's article "Best practices for computer and browser use with Claude" placed both among its experimental settings. Batch tools run several actions in one tool call, and the advisor tool lets the working model consult a higher-intelligence one. Anthropic described these as techniques it had been testing in its own implementations that showed promise but were not yet blanket recommendations. Each trades complexity or cost for a potential lift on specific kinds of workloads. Anthropic included them so developers could try them on their own workflows, and said to expect that guidance to evolve quickly.